**"Already covers" a host "in this bundle" (Claude Tag)**

This message can appear while you connect a Google Cloud identity in Claude Tag, the connection type that lets Claude call Google Cloud through workload identity federation. It means another Google Cloud connection in the bundle you chose already has that host under **Allowed hosts**, so Claude would never use the new connection for it. Fix it by removing the shared host or by choosing another bundle.